**I asked for a review with pr-review-toolkit installed and no agent ran. What now?**

The PR Review Toolkit plugin picks one of its six agents based on what your request is about. For the case where a review was requested but no agent ran, the README's troubleshooting gives three remedies: make the request more specific, mention the type of agent explicitly, and refer to the particular concern, such as "test coverage". As an illustration, the README shows the following request triggering the pr-test-analyzer agent, which reviews test quality and completeness:

```
"Can you check if the tests cover all edge cases?"
```